The same import error appears again and again in a transcript from a fitness-tracker backend. The Claude Haiku 4.5 agent asked for a plan at the start, then kept retrying alone.

Its planning help is the advisor tool (beta, header `advisor-tool-2026-03-01`), which lets an executor model consult a stronger advisor model mid-generation. Beyond the early call, Anthropic's Haiku coding system prompt block names three more triggers:

- Being stuck: errors recurring, an approach not converging, or results that don't fit.
- Considering a change of approach.
- Believing the task is complete.

The completion trigger carries an ordering rule. The executor should write the file, save the result, or commit the change before calling, because the call takes time, and if the session ends during it a durable result persists while an unwritten one doesn't. The block is meant for predominantly coding or write-task workloads and reduces accuracy on lookup-heavy ones.